**Worked example: the nested deployment sketched in MCP SEP-1686**

The Model Context Protocol (MCP) tasks proposal SEP-1686, created 2025-10-20, included a nested task flow as future work. It was an illustration and not part of the design, and the current MCP specification is authoritative. In the idea, a parent task spawns subtasks with their own task IDs, the server tracks their completion to advance the parent, and the parent stays pending (potentially in a new `tool_required` status) until all required subtasks finish.

1. The client sends `tools/call` for `deploy_application` with `_meta: {taskId: "deploy-123"}` and receives `notifications/tasks/created`.
2. It polls the parent with `tasks/get` and sees `status: working`.
3. A later `tasks/get` still reports `working` but now lists subtasks:

```
childTasks: [{
  taskId: "build-456",
  toolName: "run_build",
  arguments: {...}
}, {
  taskId: "test-789",
  toolName: "run_tests",
  arguments: {...}
}]
```

4. The client starts each subtask with `tools/call`, using the pre-generated ID. For `run_build`, `_meta` is `{taskId: "build-456", parentTaskId: "deploy-123"}`; `run_tests` uses `test-789` with the same parent.
5. It polls each child with `tasks/get` until both report `completed`.
6. When `tasks/get` on `deploy-123` reports `completed`, the client fetches the output with `tasks/result`.

Steps 3 and 4 depend on two sketched additions to the task status response, which otherwise holds `taskId`, `status`, `keepAlive`, an optional `pollFrequency` and an optional `error`. The additions are an optional `parentTaskId` and an optional `childTasks` array, whose entries carry `taskId`, `toolName` and optional `arguments`. SEP-1686 said its task metadata and status lifecycle were designed to be forward-compatible with them.